The `anthropic-workspace-id` header is where a Claude API request states its workspace ID. Set it when the API key in use is a personal key or a service account key whose scope is the organization. Applications built on the Anthropic Rust SDK (beta) have a per-request option for selecting the workspace, which Anthropic describes under "Select a workspace" on its Developer API keys page.